An endpoint manager at a retail chain deploys Claude Desktop to managed Windows and Mac devices and wants sign-in to go through the operating system's identity broker. After he saves a new URI in Entra, it shows up in a section he never created, and he assumes he made a mistake.

Brokered sign-in for the local Microsoft 365 connector in Claude Desktop on 3P needs more than the `http://localhost` URI used for browser sign-in. The connector's Entra app also needs the broker redirect URI for each operating system deployed to. On the **Mobile and desktop applications** section under **Authentication**, he selects **Edit** (the **Add URI** row on older portals), adds the URI, and selects **Save** at the top.

Microsoft Entra may then display the `msauth` URI under a separate **iOS / macOS** section. That placement is expected.